# Reading the results of a Claude API latency search

At the end of `/claude-api latency-optimize`, a report sorts candidate changes against two limits: cost per task and quality on the project's eval. Consider a document-processing agent whose owner answered neither the cost question nor the quality question. Its report might include these rows.

| Candidate | Cost per task | Eval result | Status |
|---|---|---|---|
| Fewer output tokens | At or below today's | Within the noise of today's score | Fits both limits |
| Smaller model | At or below today's | Below today's score, beyond the noise | Fails the quality bar |
| Hedged requests | Higher | Not run | Above the cost limit (default) |
| Concurrent subagents | Higher | Not run | Above the cost limit (default) |

The last two rows follow from the cost rule. Hedged requests and concurrent subagents are both paid levers, so either one raises what a task costs. With no limit set, the default is no extra cost. The levers are not dropped: each is described with its price as an option above the limit, and the label notes that the limit is the default and not the owner's choice.

The second row follows from the quality rule. For a change that can alter answers, the default bar is an eval score no worse than today's, within the noise, meaning ordinary run-to-run variation. Suppose the owner later allows a quality drop. The lowest acceptable score then becomes the number the owner gives, and if none is given, the eval's passing score.

Which result to apply is the owner's decision. If that question goes unanswered, nothing is applied.